**I thought strict tool schemas only worked on a few Claude models. Do I need a particular model or a special endpoint?**

No special choice is needed. Strict tool use, which makes Claude's tool inputs follow your JSON Schema, is available on every model through the Messages API. The endpoint is `/v1/messages`. Set `strict` on the tool definition, as in this Python SDK call:

```python
client = anthropic.Anthropic()
response = client.messages.create(
    model="claude-opus-5-6",
    max_tokens=1024,
    messages=[{"role": "user", "content": "Search for flights to Tokyo"}],
    tools=[{
        "name": "search_flights",
        "strict": True,
        "input_schema": {
            "type": "object",
            "properties": {"destination": {"type": "string"}},
            "required": ["destination"],
            "additionalProperties": False,
        },
    }],
)
```

The example uses `claude-opus-5-6`, but the feature is not limited to that model.